**Progress in a chat interface during multi-step work**

An agent asked to find all TODO comments in a codebase may alternate between writing text and calling tools such as Read, Bash or Grep. A chat interface in front of it needs to show the person that work is advancing. With the Claude Agent SDK, enable partial messages (`include_partial_messages` in Python, `includePartialMessages` in TypeScript), stream the text, and display an indicator like `[Using Read...]` for each tool. That combination is the streaming UI pattern.